**The four endings of a measured search**

A measured latency-optimization search for a Claude API workload ends in one of four ways. The plan is done, meaning every lever has a measurement and the sweep and combinations have run. The latency target is met. The budget or the time is down to what was held back. Or the developer calls it off. In the first three cases the closing stages still run, from choosing the two results through the final re-run on the eval. In the fourth, nothing more is billed.